A test engineer stages fixture files in a subfolder of the Windows temporary directory, and her sandboxed tests cannot read them.

Anthropic Sandbox Runtime (srt), in its alpha Windows support, leaves `%LOCALAPPDATA%\Temp` out of the profile read grant, the grant that makes parts of the user profile readable to sandboxed commands. Every program she runs drops files there, so nothing in it is readable through the grant.

The directory is not denied, though. It is not a secret as a whole, and sessions stage directories of their own in it, as the library does for its trust bundle. Her session may grant the fixture directory by listing it in `filesystem.allowRead`, or in `allowWrite`, as usual. Only a grant of the temporary directory itself, or of a directory above it, is refused, since that would cover everything in it.